**Which example issuer uses `https://token.actions.githubusercontent.com`**

The URL `https://token.actions.githubusercontent.com` is the `issuer_url` in the sample 200 response for `GET /v1/organizations/federation_issuers/{federation_issuer_id}`, the Claude API operation that retrieves one external OIDC identity provider registered with an organization. That field has to be an exact match for the `iss` claim of the JWT. The sample record holding this URL has the ID `fdis_01SDCCSbTxrXDpWc1phhtcfK`, and its `name` is `github-actions`.